Three environments run the same furniture-assembly helper: a laptop, staging and production. Its developer is adding tracing to the code that calls Claude and is filling in a deployment template, but he has been guessing at setting names, and a guessed name is no use in a template.

Claude Platform's OpenTelemetry SDK tracing has both SDK options and environment variables, and both are listed at `https://platform.claude.com/docs/en/manage-claude/opentelemetry/sdk.md`. That page also gives the install command for each language and the tracer provider setup, so it covers the job from installation to configuration. He can fetch it as Markdown:

```bash
curl https://platform.claude.com/docs/en/manage-claude/opentelemetry/sdk.md
```

From there he runs the install command for his language, follows the tracer provider setup, and copies the exact variable names into the template.